A cosmetics brand's formula-lookup tool uses a certificate from the company's in-house authority, while the login server it is now adding has a publicly issued one. The developer must make both trusted without breaking the first.

The proxy in a Claude Enterprise MCP tunnel has two trust settings for `https://` routes, shared by all routes:

- `upstream.tls.include_system_cas` set to `true` covers a public certificate authority (CA), or one added to the proxy's image.
- `upstream.tls.ca_file` names a bundle, mounted in the proxy's container, for any other private CA. When adding a CA, keep those already in the bundle.

Each dot is a nested key, and an existing `upstream` key is reused:

```yaml
upstream:
  tls:
    ca_file: <path of the mounted bundle>
    include_system_cas: true
```

This goes under `gateway.config` in Helm chart values, or in `config/mcp-proxy.yaml` on Docker Compose.